**Q: So the sample calculator in the Claude Cookbook tool evaluation couldn't do logs, square root functions or rounding. How on earth did the agent still get those answers right?**

It worked around the gaps. In the sample report of the "Tool evaluation" notebook (September 10, 2025; the Python agent loop sets `model = "claude-sonnet-4-6"`), the agent split calculations into basic arithmetic. For the standard deviation task it computed the mean, then the variance, then took the square root with a power:

```
(57.95918367346939)**0.5
```

The tool returned 7.61309291112813, which the agent rounded manually to 7.61. For the pH of a 3.5 × 10^-5 M solution, it rewrote the formula as -(log10(3.5) - 5) and used the known approximation log10(3.5) ≈ 0.544. That gave 4.456, rounded to 4.46.